When Claude's training data cannot supply something current, the missing piece has to come from the application that is calling Claude. What solves the problem is a structured channel in which Claude asks for fresh information and then receives it. This channel is tool use, Claude's mechanism for overcoming its default inability to access current events, real-time data, or external systems.